Progress reporting matters to a developer at a game studio whose Java utility reviews past message batches, the grouped dialogue-writing requests sent to Claude through batch processing. She wants a line printed after each page of results, so she needs to see where one page ends and to decide when the next is fetched.

Manual pagination in the Anthropic Java SDK gives that control through three methods on the page object. `items()` holds the current page's entries, `hasNextPage()` tells whether more exist, and `nextPage()` retrieves the following page.

```java
BatchListPage page = client.messages().batches().list();
while (true) {
    for (MessageBatch batch : page.items()) {
        IO.println(batch);
    }
    IO.println("Page done");

    if (!page.hasNextPage()) {
        break;
    }

    page = page.nextPage();
}
```

When page boundaries are irrelevant, `autoPager()` fetches pages automatically. On JDKs before 25, replace `IO.println` with `System.out.println`.